**Who rejects a bad request in the Ruby SDK for the Claude API**

An actionable 400 from the API, not a check inside the client, is how a malformed request should be caught, according to the contributor file CLAUDE.md in anthropics/anthropic-sdk-ruby. Contributors are therefore told to leave a caller's request alone: no validating, hoisting, merging, reordering or dropping of its parts. The only changes allowed are those the API spec calls for, with the remainder sent verbatim. Power users who need to send something further can always do so through `extra_body`, `extra_headers` and `extra_query`.